**Q: How much of the saving from an earlier compaction trigger on Claude Haiku 5.5 comes from the pricing tier, as opposed to smaller prompts?**

Most of it comes from the tier. Claude Haiku 5.5 bills prompts over 100,000 tokens at long context prices. In Anthropic's October 21, 2026 test of compaction at a token threshold on the Messages API, the default 150,000-token trigger cost $0.00605 USD per request and a 90,000-token trigger cost $0.00181 USD.

Anthropic then repriced the test with every prompt billed at the prices for prompts up to 100,000 tokens. On that basis the default trigger would cost $0.00206 USD per request, and a 90,000-token trigger would save only 12%. That 12% is what remains once long context prices are taken out of the comparison.